# Questions and answers: sending betas to the Models endpoints on 2026-10-21

These answers cover the C#, Java, and PHP SDKs and the `ant` CLI for Claude API version `2026-10-21`. A beta here is a value sent as a beta header on a request that lists or retrieves models.

**My C# `ModelListParams` has no `Betas` property. Which class has it?**
The class of the same name in `Anthropic.Models.Beta.Models`. The versions of `ModelListParams` and `ModelRetrieveParams` in `Anthropic.Models.Models` lost the property. Change the `using` line and write `await client.Beta.Models.List(new ModelListParams { Betas = [beta] })`.

**Why can't the Java builder find `addBeta`?**
The import probably still points to `com.anthropic.models.models`, where the builders of `ModelListParams` and `ModelRetrieveParams` dropped `addBeta` and `betas`, and the classes dropped `betas()`. Import from `com.anthropic.models.beta.models`, then call `client.beta().models().list(ModelListParams.builder().addBeta(beta).build())`.

**What does `Error: Unknown named parameter $betas` mean in PHP?**
A `betas` argument reached `$client->models->list()` or `$client->models->retrieve()`, and neither accepts it now. Write `$client->beta->models->list(betas: [$beta])` instead.

**My PHP code passes arguments by position. Does anything change?**
Yes. With `betas` out of the signature of those two non-beta methods, `workspaceID` and `requestOptions` each shift one position earlier, so positional calls that supply them have to be adjusted.

**Where did `--beta` go on the command line?**
The `ant models` commands no longer have the flag, and the `ant beta:models` commands are where to pass it:

```bash
# Before
ant models list --beta "$BETA"

# After
ant beta:models list --beta "$BETA"
```